**Q: What did Freedom Forever do when structured outputs arrived for Claude Agent SDK, and did it use Claude for its own development work too?**

Rob Richardson, VP of Product at the solar installer Freedom Forever, described the switch in Anthropic's case study: "When structured outputs rolled out, we stripped out our custom workarounds and just turned it on." He added, "That kind of speed matters." The case study offers this as an example of the company benefiting automatically as the SDK improves. On the development side, Freedom Forever built much of its internal tooling, benchmarks and reporting infrastructure using Claude Code, Anthropic's command-line tool for agentic coding.